**Unsure whether scripted tool calls will lower the bill?**

Billed input tokens are the number to watch. A team in doubt can pick requests that reflect its real traffic, record that figure with the `allowed_callers` field set on its tools, record it again with the field omitted, and look at the gap. Since actual savings depend on how a workload is shaped, the result from its own sample should guide any broad switch-on. The feature under test is the Claude API's programmatic tool calling: `allowed_callers` opens a tool to Claude's code in the code execution container, which requires `code_execution_20260120` or a later tool version.